`encrypted_index` and `encrypted_content` are the two encrypted fields in a response from the Claude API's web search tool, and both must be passed back in multi-turn conversations. Each citation carries an `encrypted_index`, and each search result carries an `encrypted_content`. Return the assistant's content blocks exactly as they arrived, as in this Python example:

```python
messages.append({"role": "assistant", "content": response.content})
messages.append({"role": "user", "content": "Where did he study?"})
response = client.messages.create(
    model="claude-opus-5-6",
    max_tokens=4096,
    messages=messages,
    tools=[{"type": "web_search_20250305", "name": "web_search"}],
)
```

Removing or altering `encrypted_content` causes a 400 validation error.